`multiagent_20261001` goes in the `type` field of the `multiagent` object on a CreateAgent body in Claude Managed Agents (beta). Alongside it the object may hold `workflows`, `subagents` and `advisor`. All three are optional, and each one is `{type: "enabled"}` or `{type: "disabled"}`:

```json
"multiagent": {
  "type": "multiagent_20261001",
  "workflows": { "type": "enabled" },
  "subagents": { "type": "disabled" },
  "advisor": { "type": "disabled" }
}
```

An enabled `advisor` also requires a `model`. Code that reads agents back should allow for a second value, because an existing agent can have the older `coordinator` type instead.